**Q: I've built my SCVI query model from a reference atlas with scArches. Which training settings should I start from, and how can I see how training went?**

The scArches reference in the scvi-tools skill of Anthropic's bio-research plugin fine-tunes an SCVI query model with `max_epochs=200` and a weight decay of `0.0`, passed through `plan_kwargs`. It explains the zero value as less regularization for fine-tuning, and says that this step adjusts decoder weights for query-specific effects.

```python
query_model.train(
    max_epochs=200,
    plan_kwargs={
        "weight_decay": 0.0  # Less regularization for fine-tuning
    }
)

# Check training
query_model.history['elbo_train'].plot()
```

To check training, it plots the `'elbo_train'` entry of `query_model.history`, as the last line shows. The `query_model` object is the one returned by `scvi.model.SCVI.load_query_data`.